# Why assignment leads the memo in ip-clause-review

Anthropic's claude-for-legal repository includes a plugin called ip-legal, and its `ip-clause-review` skill ranks some intellectual property clauses above others. The skill holds that IP ownership and assignment, meaning the transfer of rights from one party to another, are the highest-stakes clauses in most agreements because they are hard to fix later. It explains that a failure to get a clean assignment on an employment or consulting agreement surfaces in M&A diligence, in financing and in litigation, sometimes years after signing.

That view shapes the order of work. For an employment, consulting, statement of work (SOW) or work-for-hire document, Claude is told to run the assignment gap check first. Where assignment language is weak or missing in a document that should have it, the instruction is to flag it loudly at the top of the memo, "not buried as one line item among many."

The rest of the review covers more ground. Measuring the agreement against the team's practice profile at `~/.claude/plugins/config/claude-for-legal/ip-legal/CLAUDE.md`, the skill also flags ownership ambiguity, license-scope issues and IP warranty or indemnity problems. Claude is to check that clauses are consistent with one another, not only examine each alone, and to note jurisdiction implications: moral rights, work-for-hire, implied license and patent indemnity.

The memo's fixed sequence reflects these priorities:

1. Work-product header
2. Bottom line
3. Assignment gap check
4. Clauses by severity
5. Consistency flags
6. Jurisdiction note
7. Approval routing

Findings are given per clause and prioritized by risk, with suggested redline language (proposed replacement wording) where appropriate. The stated goal is "a memo the lawyer can act on in one pass."